# Beta status alone doesn't keep a feature out of a Claude batch

Most beta features work in batched Claude requests, though not all do. Setting a custom timeout is one that fails: a batch request runs with the default server timeout, so the beta `server_timeout_minutes` parameter is rejected with a validation error. Picking up a long response in a later request is one that succeeds, through the beta Resumable Messages feature. Both rules hold for the Message Batches API.